**How much content can one Anthropic SDK span hold, and can a Go service change that?**

Each OpenTelemetry span from the Anthropic SDK has a content limit of 0.75 MB by default, and you can change it. In Go, use `option.WithOpenTelemetryTracesMaxContentBytes()`.

The other SDKs expose the same setting under their own names. Python calls it `traces.max_content_bytes`, while TypeScript, Java and PHP use `traces.maxContentBytes`. C# has `Traces.MaxContentBytes`, and Rust has `Traces::max_content_bytes()`.

An environment variable covers it too: `ANTHROPIC_OPEN_TELEMETRY_TRACES_MAX_CONTENT_BYTES`. Keep in mind that OpenTelemetry options passed to the client in code override the environment variables as a whole, so a limit that the code leaves out uses the 0.75 MB default.